Used to developer tools that ask for a secret token, a data analyst spent ten minutes hunting for one before opening the Claude Science desktop app on his Windows laptop in the fall of 2026.

He didn't need one. The app signs in with a Claude account, and no API key is required. When it runs in its own window, on Windows or on a Mac, the steps are:

1. Click **Sign in on the web** and confirm with **Continue**.
2. Approve the sign-in on claude.ai, which the app opens in the default browser.
3. Return to Claude Science, which continues in its own window.

Anyone who has used the app before signs in with the same Claude account. The desktop app has now closed: standalone access ended December 16, 2026 (January 8, 2027 for Enterprise), and Claude Science is in Claude.